A streamed message from the Claude Messages API can hold several content blocks, so each incremental update has to say which block it changes and how. The block is identified by an `index`, and the kind of change by the `type` inside a `delta` object. The event that pairs them is `content_block_delta`. For a `text` block, an update such as `{"type": "content_block_delta", "index": 0, "delta": {"type": "text_delta", "text": "ello frien"}}` uses the delta type `text_delta`.